Keeping an edit undeployed is required early in correcting a Claude Enterprise MCP tunnel's domain or ID, and one tool works against that by deploying every change immediately: Argo CD with automated sync on. Disable the sync before touching the values, note what `setup.skip` holds, then make it `false`. Helm's instructions fill any gap for Argo CD and for `kubectl apply` users, Kustomize included. On a research preview tunnel, release 3.0.0 is the minimum.